Rewriting a text prompt again and again is one way to get a computer or browser workflow right; showing Claude the correct behavior directly is another. In the second approach, described by Anthropic on May 13, 2026 as "show, don't tell", the system records a user's actions, screenshots and optional voice narration step by step, then feeds the recording back as context when Claude runs that workflow. Anthropic applies the pattern internally in Claude in Chrome under the name "Teach Mode".